**We're a Claude Enterprise organization with an old integration that hit `/v1/organizations/usage_report/messages` using an Analytics API key. Can we keep it, and will the new numbers match?**

That endpoint and `/v1/organizations/cost_report` are not available to Claude Enterprise organizations, so move to the Usage and Cost Analytics API (beta). Two things are specific to your organization type.

First, `workspace_id` and `api_key_id` are returned as `null`, so you won't see a default workspace ID in your rows.

Second, usage totals may be larger than before. The legacy messages usage report skips usage from some Claude products, including Cowork, text chats in Claude, and Claude Code in the terminal. The Usage and Cost Analytics API counts that usage.